Running result and final result are the two terms that async tools on the Claude Messages API use for whether a result ends a tool call. The running result is a `tool_result` block with `status: "running"`, and the call remains open after it. The final result is defined by exclusion: it is any other `tool_result` block, and it brings the call to an end. Select models, such as Claude Mythos 5.1, support async tools.